An attacker who subscribes someone else's URL to MCP event webhooks can induce at most one POST per `(principal, victim-url)`, the principal being the authenticated subscriber. A second principal using the same URL is challenged again, because verification results are cached per `(principal, url)` and not per URL alone. Both properties come from a consent handshake like those of WebSub, SNS and Event Grid. SEP-3415, the Events Extension for the Model Context Protocol (created 2026-10-05, Final), calls it endpoint verification and requires it before a server activates delivery.